Which version string belongs in the `type` field of Claude's web fetch tool? The answer depends on the controls that the request needs. Skipping cached pages takes `use_cache`, whose minimum version is `web_fetch_20260309`. Leaving fetch results that code already consumed out of the API response takes `response_inclusion`, and its minimum is `web_fetch_20260318`. A developer who wants the two controls together therefore picks `web_fetch_20260318`. Azure-hosted Microsoft Foundry deployments are the exception, since they offer only the basic `web_fetch_20250910`.